**Creating and converting Fibery fields**

To add fields in Fibery, Claude has five creation tools to draw on: `create_primitive_fields`, `create_relation_fields`, `create_formula_field`, `create_multi_select_fields` and `create_files_fields`. For field conversion there are five more, named for date, formula, number, relation and select fields: `convert_date_fields`, `convert_formula_field`, `convert_number_fields`, `convert_relation_fields` and `convert_select_fields`. These tools come with the Fibery plugin listed in the Claude marketplace, which connects Claude to a user's workspace on that platform.